**We have a lot of skills on Vertex. Do descriptions get thrown away when the list is too long?**

*A teammate told me Claude Code simply drops skill descriptions once you have too many.*

Your teammate is describing the earlier behavior. Claude Code 2.1.359, released January 5, 2027, improved how long skill lists are handled on Bedrock, Vertex and Foundry. Instead of being dropped, skill descriptions were shortened to fit. On Vertex with that version, a long list therefore keeps a trimmed description where one might previously have gone missing. Those three platforms are the ones that the improvement named. `claude --version` tells you which release each machine has.